**Q: Proxy log shows `request completed`, status 308. Claude Enterprise MCP tunnel. Fix?**

Edit the connector URL. The 308 comes from your MCP server: the tunnel's proxy hands back the server's response unchanged, and that includes redirects. The same fix covers 301, 302 and 307. Find the final path that the server redirects to and put that path in the connector URL, keeping any trailing slash. For example, if the connector URL ends in `/mcp` and the server redirects to `/mcp/`, the connector URL should end in `/mcp/`. Tunnels still in research preview follow these instructions only on release 3.0.0 or later.